How do you try out an agent's own-identity access to an MCP server once the credential is saved and the issuer URL is registered? Start an ordinary Claude Managed Agents session and point it at the vault, just as you would for a vault of any other kind. Creating the credential never contacts the server, so a running session is the real test: send a message that needs one of the server's tools. This applies to `wag` credentials, which configure workload authorization grants, a Claude API beta available by request.